**Q: If our Enterprise Admin Console organization shares single sign-on with our main Claude organization, I assume both must use the same joining rules and groups. Right?**

That isn't the case. When an existing Claude organization has verified your domain and you name its Primary Owner for the new one, the two share the single sign-on connection, SCIM directory, and verified domains. Two decisions stay with each organization: how people join it, and which identity provider groups it uses. A Claude Desktop 3P pilot organization can therefore keep the default **Invite only** setting, so that only invited people join, while another organization lets people join at first sign-in or syncs them from the directory through JIT or SCIM provisioning.